An indie studio has Claude Fable 5 building a level editor for a puzzle game across a multiday run. The lead developer wants the work checked against the design document along the way, but is unsure how to word the request.

For long-running Claude Fable 5 tasks, there is a recommended self-verification instruction:

```text
Establish a method for checking your own work at an interval of [X] as you build. Run this every [X interval], verifying your work with subagents against the specification.
```

The developer replaces `[X]` and `[X interval]` with the studio's chosen cadence, for example each completed editor feature. The first sentence has Claude Fable 5 set up its own checking method. The second makes the check recur, assigns it to subagents (separate agents that take on a delegated task), and names the specification as the standard. Separate, fresh-context verifier subagents tend to outperform self-critique.